# Troubleshooting: web app activity is missing from Claude for Government logs and analytics

**Applies to:** Administrators whose agency moved from Claude for Government Web (the retired web app) to Claude Desktop connected to Claude for Government.

**Symptom.** Audit events or usage figures that you expected are absent from your SIEM or log tool, or from the Analytics page.

**Check 1: Did the activity happen in the web app?** If it did, nothing is broken. The Claude for Government Compliance API and the Analytics page both exclude web app activity, and administrators cannot download the web app's audit events or usage numbers. The user import is no substitute, because it copies a user's conversations and projects.

**Check 2: Are new events missing as well?** Look at how your tool is configured. Compliance API keys from the web app do not carry over. Create a new key in the admin portal and point the tool at the new address. A tool that still uses the old address misses new events and may show no error at all. Event types and request parameters have also changed from the web app's.

**Check 3: Is the service having trouble?** Open status.claude.com and look under Claude for Government, which is where service status for the product is posted.

**Still unresolved.** Report the problem. Open the admin portal in a browser, at your Claude for Government address followed by `/gateway`, and select the **Support** link in the footer. Contacting your agency's Anthropic representative is the other route available to administrators.